Filtering TRES Finance sub-transactions through GraphQL depends on exact names. Dates are bounded with `timestamp_Gte`/`timestamp_Lte` (DateTime) and amounts with `amount_Gte`/`amount_Lte`. `excludeGasFees: true` removes gas and fees, while `excludeRollups: true` removes what is already rolled up. `belongsTo_In` selects by wallet, `asset_In` by asset key, `balanceFactor` (-1 / 1) by direction, and `type`/`type_In` by sub-transaction type. Senders and recipients take `sender_Identifier_In`/`recipient_Identifier_In`; a single method id takes `tx_MethodId`, and a list takes `tx_Classification_MethodId_In`. These `subTransaction` filters are listed as verified in `tres-rollup-review`, a skill in the TRES Finance plugin for Claude Code.